**Swapping models to cut costs: will my spans disappear?**

*My dashboards are built on OTel spans from claude-opus-5-5 calls. Finance wants some traffic moved to claude-haiku-4-5-20251001. Is tracing a premium-model perk I'd lose?*

You keep it. OpenTelemetry (OTel), the vendor-neutral tracing standard that Claude Platform uses to record requests as traces made of spans, works with every Claude model. No model tier gates it, so a request to claude-haiku-4-5-20251001 can be traced just as a request to claude-opus-5-5 can. The variable to check is the platform you call Claude through, because that decides which APIs have tracing listed. Messages API tracing is listed on every supported platform, while Managed Agents tracing is listed on the Claude API, Claude Platform on AWS, and Claude Models on Google Cloud (Anthropic managed).